**Q: I've already used the `commands` field in a Claude Code plugin. I'm guessing `agents` in `plugin.json` is written the same way?**

You guessed correctly. The `agents` field has the same format as `commands`: one string or an array of strings, each naming an additional directory or file. Here those locations hold agent definitions, and the default value is `["./agents"]`.

```json
{
  "agents": "./specialized-agents"
}
```

According to the manifest reference in the plugin-dev plugin, authors use the field to group agents by specialization, to separate general-purpose agents from task-specific ones, and to load agents from plugin dependencies. The field belongs in the plugin's manifest, `.claude-plugin/plugin.json`.